**I'm new to this. One of our faster Claude API setups gives something up in exchange for the speed, and I can't see where the options table records the sacrifice. Where does it go?**

Put it in the Note column, the last of the five in the options table. In a measured latency search, where many changes to a Claude API workload are weighed on an eval, Note does two jobs. It records which route measured the lever, and, when the lever is a trade, it says what the trade gives up.

The numbers stay next door in Result: the ratio to the same pass's baseline with its interval, then quality and cost per task. Note adds how those numbers were obtained and what was exchanged for the speed.